How much could be exposed decides which response a Claude Enterprise MCP tunnel incident needs. If the exposure might reach a host, an Owner's account, stored keys, or setup and connect tokens together, review the conditions for the compromise response. Where just one token kind is affected, the leaked-token steps apply. A setup token leak skips their final step, because deploying new connect tokens is needed only when a connect token leaked.